After a long outage at its monitoring host, a campsite-reservation app gets no traces from Claude, although the host is nearly back. The on-call developer needs the steps to restart the flow.

The Claude API disables an OpenTelemetry destination, the endpoint it exports spans to, after a `3xx` redirect or 24 hours in which all deliveries fail. To resume export:

1. Fix the cause. Hovering over **Disabled** in the **Delivery** column shows the reason.
2. Open platform.claude.com/settings/opentelemetry in the Claude Console and set the **Workspace** filter to **All**.
3. Click the destination.
4. Click **Send test** to check the fix.
5. Click **Enable**.

Export restarts within about a minute. The **Delivery** column can still show **Failing** with the old error until the next delivery happens, so that leftover message doesn't prove the fix failed. Spans dropped during the disabled period aren't sent later.